The "Quality patterns" paragraph in the `Workflow` tool description lists three techniques for multiagent work. `Workflow` is the custom tool that runs subtasks as parallel agents in Anthropic's Python orchestration mode example for the Claude API, which uses `claude-opus-5-6`.

- **Adversarial verification:** a second wave of agents checks the first wave's findings against the original material.
- **Completeness critic:** one agent hunts for what the others missed.
- **Multiphase sequencing:** understand, design, implement and review run as separate workflow calls, and results are read between phases.